Whether an organization's administrators may change or delete an RBAC (role-based access control) Role depends on what kind of role it is. Roles provisioned by Anthropic are closed to both actions, and the Anthropic Terraform provider marks them with `source.built_in`. Roles that administrators are able to change and delete are marked with `source.custom`. Both markers are read-only and come from the `anthropic_beta_rbac_role` data source.

```
source.built_in
source.custom
```